Ravi is writing a shell script that should check on a Claude Code task and stop it at the end of the day. He doesn't want to open an interactive screen for that, so he needs some handle for pointing at the right job.

Every Claude Code background session, a conversation that keeps running without a terminal attached, has a short ID usable from the shell. Claude Code prints the ID when a session is started with `claude --bg`. If Ravi missed it, each session's ID is also its directory name under `~/.claude/jobs/`:

```bash
ls ~/.claude/jobs/
```

He then passes the ID to commands such as `claude logs`, `claude attach`, `claude stop`, `claude respawn`, and `claude rm`. These commands are useful for scripting, or whenever he would rather not open agent view (`claude agents`, in research preview), the screen that lists the same sessions.